It is Monday, and the person responsible for business development at an advisory firm has time for perhaps five calls. Dozens of possible deals are open, some have gone quiet, and he has to choose whom to phone first.

The Orion plugin for Claude addresses this under the heading of understanding business opportunities. The plugin connects Claude to Redtail, Orion's CRM, and to Orion Connect, its portfolio accounting solution. According to Orion, a user can ask for a read on the opportunity pipeline, meaning the set of potential business in progress. The read covers where opportunities stand, what is stalled and what is close. Along with it comes a prioritized list of prospects and clients worth reaching out to next, so he can start his calls from the top of that list.